**Writing tool schemas by hand is tedious. Any shortcut?**

I have several functions to expose as tools through the Claude API, and I don't want to type out JSON Schema for each one.

**Answer:** You can have Claude write the schemas for you. For each function:

1. Copy the tool function's code.
2. Go to Claude and ask it to write a JSON schema for tool calling.
3. Include Anthropic's documentation on tool use as context.
4. Let Claude generate a properly formatted schema that follows best practices.

Once Claude has produced the schema, copy it into your code file. A new chat on Claude.ai works for this, with your request and the function in the message box.